Can a hijacked tool call reach a server you have never heard of? In a self-hosted sandbox for Claude Managed Agents (beta), it can if outbound traffic is left open, because the sandbox's network reach is set by the developer's VPC and firewall configuration. Narrowing that configuration to only the endpoints the tools need closes the gap. These rules are the network egress controls that self-hosting puts in your hands.